**Reading a "removed" line in a request diff**

Comparing two consecutive Claude API requests with `prefix_diff.py` can print an attribution line like this:

```text
messages[2] (user) content[1] (text) removed: {"text":"<reminder>Answer in one sentenc...
```

Text that rode along on a user turn once has been taken off for the following request, which changes a message already sent to a preserved thinking model such as Claude Mythos 5.1. Status lines and token counts that get stripped or rebuilt do the same. The pattern is called injection, and the script's `--scan` mode searches source code for regex-stripped reminder tags.